"I have a question about my bill" and "This charge seems wrong" use similar vocabulary but belong in different queues. Mateo, a backend developer, already feeds Claude similar past tickets as examples, yet borderline messages like these still get misfiled.

Chain-of-thought prompting addresses this: the prompt asks Claude to reason before choosing a label. In the Claude Cookbook classification guide (May 19, 2024), whose Python notebook sets `claude-haiku-5-5`, adding it to the RAG classifier (the version using retrieved examples) resolved most of the edge cases that challenged earlier approaches, and accuracy rose from 94% to 97%. Explicit reasoning through each decision helps separate ambiguous cases. Mateo ends his prompt this way:

```
First you will think step-by-step about the problem in scratchpad tags.
You should consider all the information provided and create a concrete argument for your classification.
Respond using this format:
<response>
<scratchpad>Your thoughts and analysis go here</scratchpad>
<category>The category label you chose goes here</category>
</response>
```

Some errors remained, all in the two billing categories.